Given a choice between a short model name and a dated one, Claude API code should take the short alias whenever one exists, and should never build an ID by guesswork, since a wrong ID causes an API error. For Claude Opus 4.5 the dated form is `claude-opus-4-5-20251101` and the preferred alias is `claude-opus-4-5`. Either string points to a deprecated model, due to retire from the Claude API on Jan 22, 2027, and `claude-opus-5-6` is the suggested replacement.